A developer at a podcast-hosting company is setting up credentials for a script that only fetches hashes and proofs from the Access Transparency log. He is surprised that it needs the same permission as reading the Activity Feed.

The reason lies in one part of the transparency log, a beta feature for eligible Access Transparency customers. Entry bundles, served at `GET /v1/compliance/transparency_log/tile/entries/{index}`, are groups of log entries, and they hold event plaintext: the canonical bytes of every Access Transparency event they cover. Because that content is readable there, the Activity Feed's scope is required across the whole transparency log surface, including proofs and hash tiles.

He should call these Compliance API endpoints with the key and scope he already uses for the Activity Feed.